**Q: How many tabs per workbook with Claude's Excel Skill?**

Aim for 2-3 sheets. The Claude Cookbook notebook "Claude Skills for financial applications" (October 15, 2025) recommends that size because, in its authors' testing, it works reliably and generates quickly. It is a recommendation drawn from their tests with the `xlsx` Skill. The notebook's own examples follow it: the financial dashboard, requested from Python through a beta call to `claude-sonnet-5-5`, has two sheets named "P&L Summary" and "Key Metrics", and the portfolio analysis workbook also has two. When a dashboard is complex, the notebook advises creating multiple focused files instead of one complex file.